**What's the end goal Canto is aiming at with all these agents?**

CEO Wain Kellum calls it the north star: an agentic operating model that gives customers an extraordinary experience and generates more than enough to fund what Canto builds next. An agentic operating model here means running the business with AI agents, in Canto's case its own agents on Claude, doing work in areas such as support, engineering, and finance. Kellum, who leads the digital asset management software company, described the goal in Anthropic's "Voice of the CEO" interview. It has two halves, one about customers and one about money to reinvest.